**How to validate Slack IDs before sending them to the Claude Tag API (Python)**

Three format mistakes in a Slack ID earn a `400` from the Claude Tag API (beta, Claude Enterprise organizations only): the wrong first letter, any character other than capital letters and digits after that letter, and a length above 32 characters. The rules apply wherever Slack's own ID goes, which is a query parameter or the `slack` object in a request body. A local check catches all three.

1. Learn the allowed first letters. Slack's own channel ID starts with `C` or `G`. Slack's own workspace ID, which Slack's API calls the team ID, starts with `T`, or `E` for an Enterprise Grid.

2. Encode the rules.

```python
import re

SLACK_CHANNEL = re.compile(r"[CG][A-Z0-9]{0,31}")
SLACK_WORKSPACE = re.compile(r"[TE][A-Z0-9]{0,31}")

def is_slack_channel_id(value: str) -> bool:
    return SLACK_CHANNEL.fullmatch(value) is not None

def is_slack_workspace_id(value: str) -> bool:
    return SLACK_WORKSPACE.fullmatch(value) is not None
```

3. Apply the check in the right places: the `slack_channel_id` and `slack_workspace_id` query parameters, and Slack's own IDs under `slack` in a request body.

4. Skip it for `slack_channel_id` and `slack_workspace_id` fields in a request body or a response. There the same names hold the `id` that the Claude Tag API issues, which starts with `slch_` for a channel and `slws_` for a workspace. Those values fail both patterns, just as they would fail as query parameters by starting with the wrong letter.

The functions also reject a `wrkspc_` value, which is a Claude Platform workspace ID and has nothing to do with Slack. They test format only and can't tell you whether a channel exists.